**The `configLibrary/` directory is not for copying**

The `configLibrary/` directory holds Claude Desktop on 3P (third-party inference) files that include the API key. Do not copy them to set up another device or user account, whether through a setup script, a disk image, or a profile template. Where the app can use the device's secure storage, the key in those files is encrypted for the OS user account that saved it. On a different device or account, the app shows the banner **Claude can’t read your saved key** and starts no sessions until the user enters the key and restarts the app.